**Q: Does the synthesize-research skill just collect complaints from each interview? That's all I'd expect it to pull out.**

No, complaints are only part of it. The synthesize-research skill in Anthropic's product-management plugin tells Claude to extract six things from each research source:

- **Key observations:** what users said, did or experienced.
- **Quotes:** verbatim quotes that illustrate important points.
- **Behaviors:** what users actually did, versus what they said they do.
- **Pain points:** frustrations, workarounds and unmet needs.
- **Positive signals:** what works well, and moments of delight.
- **Context:** user segment, use case and experience level.

Complaints fall under pain points, and the positive signals item has Claude record what is going well too.